**First day with the Python SDK. I already have an agent and an environment. What's the shortest route from `data.csv` on my laptop to a Claude Managed Agents session that has it?**

Two calls do it. The first sends the file to the Files API, and the second creates the session with that file listed as a resource:

```python
file = client.files.upload(file=Path("data.csv"))

session = client.beta.sessions.create(
    agent=agent.id,
    environment_id=environment.id,
    resources=[
        {
            "type": "file",
            "file_id": file.id,
            "mount_path": "/data.csv",
        },
    ],
)
```

Notice that the upload lives on `client.files`, whereas session creation lives on `client.beta.sessions`, since Claude Managed Agents is a beta feature. The `file.id` from the first call links the two. With this `mount_path`, the agent finds the data at `/mnt/session/uploads/data.csv`. On Amazon Bedrock, sessions get files without the Files API, so this pattern doesn't apply there.